A special education co-teacher picks up a colleague's civics plan ten minutes before class. She needs to see quickly which standard it targets and whether any student needs were considered.

Plans written with Anthropic's `k12-lesson-differentiation` skill, which adapts a lesson into tiered versions, put both answers at the top. The social studies teacher plan template opens with a header giving the standard verbatim, the grade, the state, the duration in minutes and the discipline, which is history, civics, geography or economics.

Below that is a learner-needs line. When the teacher specified needs while requesting the plan, the line describes them. When no specific needs were provided, it reads exactly: "UDL defaults applied — sentence supports and vocabulary support across all tiers." Seeing that sentence tells the co-teacher that no particular needs were given and that the default supports appear for every group.